An architecture firm keeps several Google Cloud projects: one for rendering, one for its website and one that procurement subscribed to the Anthropic-managed Claude service. Daniel, the office's systems administrator, has to tell the desktop app which of them to use.

For Claude Models on Google Cloud (Anthropic managed), Claude Desktop on 3P has the key `inferenceAnthropicGoogleCloudProjectId`, labeled "Google Cloud project ID" in the app. It is a string, available since version 19.9903.0, and it names the Google Cloud project that is subscribed to the service. Daniel enters the ID of the subscribed project, not the rendering or website project. He can set it in an MDM profile or the local configuration file without prompting anyone. A value returned from a bootstrap server, by default, applies only after the user approves it, unless machine-scoped device management set that server's address.